Suppose you subscribed to Claude, tried the paid features, and concluded you no longer want them. You do not have to wait for a particular date to act: the paid plan may be canceled at any point. This flexibility matters because a Claude Pro subscription otherwise renews by default at the end of each monthly or annual billing period.